**Q: I'm in-house. Am I right that the employment-legal investigation skill won't ask me to pick a matter workspace by default?**

Yes. The internal-investigation skill in Anthropic's claude-for-legal repository tells Claude to check `## Matter workspaces` in the practice-level CLAUDE.md, the plugin's configuration file. If `Enabled` is `✗`, which is the default for in-house users, Claude is to use practice-level context and the matter machinery stays invisible.

The prompt appears only when matter workspaces are enabled and no matter is active. In that case the skill has Claude ask:

> "Which matter is this for? Run `/employment-legal:matter-workspace switch <slug>` or say `practice-level`."